# Choosing among Claude Code's scheduling and notification tools

An agent built on the TypeScript Agent SDK (`@anthropic-ai/claude-agent-sdk`) can call several Claude Code tools that deal with later work. Each one answers a different question.

**What cron jobs are already scheduled?** `CronList` answers this, and its input is an empty object. The result covers two groups: durable jobs, which are stored in `.claude/scheduled_tasks.json`, and session-only jobs belonging to the current session.

**Can one prompt run after a pause?** `ScheduleWakeup` sets a single wake-up that fires its `prompt` once the delay has passed. The self-paced `/loop` command is built on it. The runtime keeps `delaySeconds` between 60 and 3600, so the shortest wait is a minute and the longest is an hour.

**Should the run be hosted in the cloud?** `RemoteTrigger` manages cloud scheduled tasks, previously named routines, which are Claude Code runs in the cloud that start on a schedule or a trigger. The `/schedule` command uses this tool. It exists only in a session signed in with a claude.ai account whose plan has cloud scheduled tasks enabled. It is missing when the organization's `allow_remote_sessions` policy is off. From Claude Code v2.1.227, it is also missing when an Owner has turned scheduled tasks off for the organization.

**Does the user need to be alerted?** `PushNotification` sends the user a proactive push notification. Its input is `{ message: string; status?: "proactive" }`, and `message` should be shorter than 200 characters, since mobile operating systems cut off longer text. Delivery depends on Anthropic-hosted infrastructure, which Amazon Bedrock, Claude Platform on AWS, Google Cloud's Agent Platform and Microsoft Foundry cannot reach.